The plan-zoom-integration skill belongs to the partner-built Zoom plugin in Anthropic's knowledge-work-plugins repository on GitHub, at `partner-built/zoom-plugin/skills/plan-zoom-integration/SKILL.md`. Its job is to take an idea for a Zoom integration and turn it into an implementation plan that covers architecture, auth, and delivery milestones. According to its description, the skill is the one to use when someone needs a practical build plan, a phased delivery sequence, a risk list, and a next-step recommendation.